**Q: People keep saying "prefix" and "breakpoint" when they talk about caching on the Claude API. What do those mean? Is the prefix just my system prompt?**

The prefix is broader than the system prompt. In prompt caching, which stores content the model has already seen so later calls don't reprocess it, the prefix is the part at the start of the prompt that repeats from call to call. It includes the tools, the system prompt and the prior messages.

A cache breakpoint is the marker for how much of the prompt to cache, and the prefix ends there. You can have the breakpoint placed for you with a single top-level `cache_control` (automatic caching), or place up to four yourself with explicit cache breakpoints.